**Q: We roll out the desktop app to our developers. I'd like Claude to keep its hands off the iOS Simulator, and I don't want scripts running when people open HTML files in remote sessions. Can developers just set that in their own config?**

Both controls exist in Claude Code, but neither goes in a developer's own settings file. They are managed-only keys, so your organization deploys them in managed settings.

`disableMobileSimulatorTools` blocks Claude's tools in the desktop app's iOS Simulator pane. `disableRemotePreviewScripts` turns off scripts in HTML files that developers open in the desktop app's SSH and WSL sessions. The second key is specific to those SSH and WSL sessions, so check that those are the remote sessions you have in mind.